# Questions about developer tools and Claude Tag cloud connections

Claude Tag's federated agent access gives Claude in Slack channels an AWS role or a Google Cloud identity. On the hosts in a connection's **Allowed hosts**, Agent Proxy puts the connection's credential on Claude's requests, and some tools stop working as a result. The answers describe current behavior, which may change.

**Can Claude run a Docker login against Amazon ECR?**
Not on a host that the AWS connection allows. Agent Proxy replaces the registry password with an AWS signature, so Docker can't log in.

**Can npm or pip install from AWS CodeArtifact?**
No, not on those hosts. Package managers send a CodeArtifact token, and Agent Proxy replaces it with an AWS signature.

**Which command-line tool should Claude use for Cloud Storage?**
Claude should use `gcloud storage`. On hosts that a Google Cloud connection allows, `gsutil` requests fail with a `401` error.

**Our connection is only for BigQuery, but Claude also downloads Go modules and signed URLs. What should we change?**
Leave Cloud Storage out of the connection. List only the other Google hosts Claude needs in **Allowed hosts**, then allow `storage.googleapis.com` without a credential. Both kinds of download then work from that host.

**We use a connector with a Google service account key instead of federation. Are we affected?**
Yes, if the connector's **Allowed websites** cover Cloud Storage, as `*.googleapis.com` does. The limits on signed URLs and Go module downloads then apply. If Claude doesn't need that connector for Cloud Storage, list the specific Google API hosts it needs.